**CHANGELOG.md in claude-quickstarts subdirectories**

CHANGELOG.md is the file in which the anthropics/claude-quickstarts repository records changes to files that carry a copyright notice. The repository's CLAUDE.md development guide states this under its "Legal" heading: when such a file is changed, the change is added to the CHANGELOG.md of that file's subdirectory. The rule depends on the file having a copyright notice.